Filling a model template with a public company's figures from a 10-K or 10-Q takes six steps in Anthropic's anthropics/financial-services repository. First the filing is found, and next its reporting currency is established. The third step goes to the financial statements, the fourth maps their line items onto the model's lines, and the fifth draws supporting detail from the notes. The last covers how much history to extract. This sequence comes from `references/sec-filings.md`, the SEC filings reference of the model-builder plugin's 3-statement-model skill.